**On call tonight and an alert shows 403 `user_profile_billing_not_authorized` from the Claude API. Is there a triage order?**

There is. In linked billing, part of the Claude Platform OAuth beta, this code says that no connection (the record tying a customer's Claude organization to one of your user profiles) allows the request to bill the profile it names. The response won't give the reason, so work through four causes in sequence:

1. The request itself is wrong.
2. The customer never linked through this app.
3. The connection has ended.
4. The status reads `connected`, yet the request is still refused.

To separate causes 2, 3 and 4, check whether the customer is linked through the app that you expect.